Femi is writing one routing function for a travel agency's desktop automation. Requests to scroll, pause or capture the screen all pass through it, and he wants to know which parts of each request stay the same.

In the Claude API beta Messages reference, computer toolset blocks such as `BetaComputerScrollToolUseBlock`, `BetaComputerWaitToolUseBlock`, `BetaComputerScreenshotToolUseBlock` and `BetaComputerZoomToolUseBlock` share one shape. Each has `type: "tool_use"`, an `id` string, `toolset_name: "computer"` and an optional `caller`, which says whether the model invoked the tool directly or a server tool did so on its behalf. Two parts vary: `name`, the member tool's name ("scroll", "wait", "screenshot" or "zoom"), and `input`, which is specific to that tool.

```json
{
  "type": "tool_use",
  "id": "call_3",
  "name": "wait",
  "toolset_name": "computer",
  "input": { "duration": 10 }
}
```

Femi can check `toolset_name`, then switch on `name`.